A passing test isn't full proof that a narrow AWS organization policy exception is complete. When you connect your own Amazon S3 bucket for Enterprise Frontier Safeguards (beta), Anthropic's calls come from roles prefixed `anthropic-storage-broker-` or `anthropic-review-broker-`. Coverage of the second prefix goes unverified by the Claude Console check, so confirm it in the policy yourself. The gap exists because **Test setup** makes no attempt to use the `review` role.